**When the Setup token option is ruled out for an MCP tunnel**

Sharing a single certificate authority (CA) across several clusters removes **Setup token** from the certificate choices for a Claude Enterprise MCP tunnel, which leaves **Your own CA** and **Your own server certificate**. The deployment method can narrow the list further. An engineer who installs the tunnel stack through Kustomize or `kubectl apply` has just one option left, and it is **Your own server certificate**.